A minimal implementation of the Claude API bash tool (`bash_20250124`) takes four steps:

1. Create a persistent bash session, one long-lived shell process in which every command runs.
2. Process Claude's tool calls, the `tool_use` blocks that carry a command or a restart request.
3. Return the result to Claude in a `tool_result` block.
4. Implement safety measures, such as validation and restrictions on commands.

Claude's only part is determining which command to run. The shell process belongs to the application, as do the timeout and the safety checks.